A single API that reaches 73 text-to-speech, 54 speech-to-text and 20 speech-to-speech models is what one voice AI platform claims in its entry on the Claude marketplace. The same entry says the platform's voice agents handle phone calls in both directions, placing them and answering them. These figures and this description come from the listing for Speko.